**Q: We're comparing a few Claude models for a cache-heavy pipeline. How do write and hit prices line up across Fable 5.2, Mythos 5.2, Sonnet 5.6, Opus 5 and Haiku 4.5?**

Prompt caching bills writes (storing a prefix for 5 minutes or 1 hour) and hits (reusing it) separately. Prices per million tokens:

| Model | Base input | 5m write | 1h write | Cache hit |
| --- | --- | --- | --- | --- |
| Claude Fable 5.2 | $8 | $10 | $16 | $0.20 |
| Claude Mythos 5.2 (limited availability) | $8 | $10 | $16 | $0.20 |
| Claude Sonnet 5.6 | $2 | $2.50 | $4 | $0.10 |
| Claude Opus 5 | $5 | $6.25 | $10 | $0.50 |
| Claude Haiku 4.5 | $1 | $1.25 | $2 | $0.10 |

Hit prices don't follow base prices: Claude Opus 5 has cheaper input than Claude Fable 5.2 but a costlier cache hit.